`tool_info` identifies the party that runs or provides a tool listed in an Inference hooks tool call frame (Claude Enterprise only). It gives no account of which systems or data the tool can reach. `type` is the one field guaranteed on every tool. Any other field that is inapplicable or unknown is dropped from the object, and `null` is never used in its place. The smallest valid form is therefore:

```json
{"type": "client"}
```